**Prefill continuation picks up in mid-sentence**

Prefill continuation, in which a cut-off response is resent as the final assistant message, lets Claude resume seamlessly even partway through a sentence. Only the legacy Claude Haiku 4.5 accepts it. In the Claude Cookbook notebook of May 8, 2024, the first response broke off at "causing the rest of the flock". The second response, stored in the Python variable `message2`, was printed like this:

```python
print(message2.content[0].text)
```

Its text began with "to disperse in a whirlwind of vibrant colors" and went on to finish the story. Current models return a 400 for such a request.